**I assumed subagent hooks fire for every subagent, but mine never run for Claude Code's built-in `web-fetch` subagent. Is that a bug?**

It's intended behavior. For the built-in `web-fetch` subagent, Claude Code runs `SubagentStart` and `SubagentStop` hooks from managed settings only. If your hook is configured anywhere else, it is skipped for that subagent.

The fix is to hook the tool call. Match `WebFetch` in a `PreToolUse` hook where you would have used `SubagentStart`, and match `WebFetch` in a `PostToolUse` hook where you would have used `SubagentStop`. If your hooks do come from managed settings, the subagent events work for `web-fetch` and you don't need the substitute.